Bullet points inside a table cell are made the same way as list items in the body of a document when using the `docx` JavaScript library. Each paragraph names an entry from the Document's numbering config, here one called "bullet-list". The pattern appears in `docx-js.md`, the docx skill tutorial of the resume-generator demo in anthropics/claude-agent-sdk-demos:

```javascript
new TableCell({
  width: { size: 4680, type: WidthType.DXA },
  children: [
    new Paragraph({
      numbering: { reference: "bullet-list", level: 0 },
      children: [new TextRun("First bullet point")]
    })
  ]
})
```

What makes the paragraph a list item is its `numbering` option.